**I set `autoModeEnabled` to `false`. Why do my gateway logs still show review requests from Claude Desktop?**

That setting, shown as **Allow Auto mode**, removes Auto mode from both tabs, but it doesn't govern every review request. With Claude Desktop 19.28495.1 or later on an LLM gateway, sessions in the Claude tab in **Manual** mode ask the model provider behind the gateway to review Claude's actions, and they keep doing so when `autoModeEnabled` is `false`. What you're seeing is expected. The setting that ends those requests is **Server-side Auto mode checks** (`inferenceGatewayAutoModeServerChecks`). Be aware that with it off, shell commands in **Manual** mode run unreviewed and, by default, without an approval prompt.